The exclusions from the Rule 206(4)-1 (Marketing Rule) definition of advertisement number three in the Claude for Financial Advisors SEC compliance checklist, a July 2026 snapshot: extemporaneous live oral communications, information in regulatory filings, and most one-to-one communications without hypothetical performance. Falling outside the definition does not lift every duty. The checklist says the Section 206 antifraud duties apply to all of an adviser's client communications, and it summarizes them as no untrue statements, no misleading omissions, and disclosure of conflicts.